Composability is a property of Claude Skills, the packages of instructions, code and resources that give Claude specialized capabilities. It means that several Skills can work together, even within a single request. A workflow too complex for one Skill can draw on more than one, so a request is not limited to a single area of expertise such as Excel or PowerPoint generation.